**Q: How can I tell whether Anthropic is successfully fetching my identity provider's signing keys? I just created the issuer through the Claude API and would like something to monitor.**

Read `poll_status` on the issuer object returned by the beta Create Federation Issuer endpoint (`POST /v1/organizations/federation_issuers`). It reports the live state of Anthropic's polling of the issuer's JWKS, its set of signing keys. The example response shows a number, `consecutive_failures`, and two timestamps, `last_fetched_at` and `next_poll_at`:

```json
"poll_status": {
  "consecutive_failures": 0,
  "last_fetched_at": "2019-12-27T18:11:19.117Z",
  "next_poll_at": "2019-12-27T18:11:19.117Z"
}
```

Allow for null. `poll_status` is typically null for inline-key issuers, which are not polled, and also when polling has not started yet or the status is temporarily unavailable. Single-issuer retrieval and list responses populate it too.